An architecture firm runs its Claude Enterprise MCP tunnel on two Docker Compose hosts in front of a project database. The server certificate on the second host has expired, and the admin is about to run the renewal command there.

The setup component's renewal steps apply only when the setup component issues the certificate, and they run in a cluster or on the first Docker Compose host. An added host that copies its certificate from the first host skips them. The admin shouldn't renew on the second machine. If the first host's certificate also needs renewal, she renews it there, and then she copies the new certificate to the added host.

A second kind of install skips these steps as well. If the firm issued the server certificate itself, it would renew that certificate itself.